Can a platform respond to a Safety Case on behalf of a customer who keeps their own bucket? Under Enterprise Frontier Safeguards (EFS) it can't: that customer does the reviewing, and responding to those cases is closed to the platform. The work falls to the platform's team only when the platform holds the customer's bucket, and in that arrangement the team follows the Review Safety Cases procedure.